A veterinary clinic's front-desk assistant sends Claude the same long clinic handbook with every question. Mornings are nonstop, while afternoon questions come about twenty minutes apart. The developer wants to stop paying full price to reprocess the handbook.

Prompt caching on the Claude API stores the opening part of a prompt for reuse, and a `cache_control` marker on a content block says where the stored part ends. The marker comes in two forms, which differ in time to live (TTL) and in what it costs to write the entry:

```json
"cache_control": {"type": "ephemeral"}              // 5-minute TTL (default)
"cache_control": {"type": "ephemeral", "ttl": "1h"} // 1-hour TTL
```

Writing a 5-minute entry is billed at 1.25× the base input price. Writing a 1-hour entry is billed at 2×. Leaving out `ttl` selects five minutes, which covers the morning rush. Twenty-minute gaps outlast it, so the afternoon pattern is where `"ttl": "1h"` becomes worth pricing.